**Q: In scripted, non-interactive Claude Code runs, can I control how long the first turn waits for slow MCP servers to connect?**

`CLAUDE_CODE_MCP_STARTUP_WAIT_MS` does this in Claude Code v2.1.274 or later. It gives the time, in milliseconds, that the first turn of a non-interactive session waits for MCP servers still connecting, and it takes the place of the default first-turn wait. For a ten-second wait, set it in the shell that launches `claude`:

```bash
export CLAUDE_CODE_MCP_STARTUP_WAIT_MS=10000
```

There are exceptions to know. Some servers keep a wait of their own whatever value you choose, so `0` skips the wait only for every other server. In a self-hosted environment, the variable changes only how long the wait lasts.